**Q: Since our data-handling settings changed, our old attestation notes have disappeared from the Security posture page, and re-attesting one control won't save. Were the notes deleted, and is the save broken?**

Both symptoms fit intended behavior. Those notes are comments, the written answers saved with attestations on the Security posture page in claude.ai. Some data-handling settings, such as those of a HIPAA-ready Enterprise plan, can prevent an organization from saving comments.

A comment saved before such settings applied remains stored, but the page hides it. When someone attests again to a control with a hidden comment, the page usually refuses the save in order to protect that comment. The refusal is not guaranteed in every case.